Built-in and MCP tool calls in Claude Managed Agents can pause for the client's decision, and a case for `agent.custom_tool_use` does nothing to answer them. The fix is a confirmation sent whenever such a call arrives with the `ask` permission. Here `approve` is code that you write, and the TypeScript call is a beta SDK method:

```typescript
if (event.evaluated_permission === "ask") {
  await client.beta.sessions.events.send(session.id, {
    events: [{
      type: "user.tool_confirmation",
      tool_use_id: event.id,
      result: (await approve(event)) ? "allow" : "deny",
    }],
  });
}
```

Place this check under cases for two more event types, `agent.tool_use` and `agent.mcp_tool_use`.